# Design note: arranging federated connections into bundles in Claude Tag

In Claude Tag's Federated agent access, a connection is added to a bundle, and applying the bundle in more places makes the connection usable in more channels. The rules differ by connection type, and they shape how bundles should be laid out.

**AWS roles and token endpoints have one home.** Each can be connected in a single bundle only. Reaching more channels therefore means applying that one bundle in more places. Relocating an AWS role takes two steps: delete the connection from its present bundle, then connect the role again from its own dialog and select the new bundle.

**Gateways can join further bundles.** A registered gateway's row in the **Gateways** table offers **Add to bundle**, or **Add to another bundle** when it is already in one. Prefer that button to retyping the address, which normally runs the connection check again, leaves the stored result as it was, and only then reaches the bundle step.

**Google Cloud identities in one bundle need separate hosts.** Claude uses the first connection in a bundle whose hosts match a request, so a later connection with a shared host would never be used for that host. The **Connect a Google Cloud identity** dialog refuses to connect until the overlap is gone, even when the provider or service account differs. You can drop the shared host from the new connection's **Allowed Google hosts**, select a different bundle, or first narrow the existing connection's **Allowed hosts** in its **Edit connection** dialog.

**Wildcards are broad.** The pattern `*.googleapis.com` takes in every subdomain, although it leaves out `googleapis.com` itself.